**Our dependency bot opened a PR to bump `anthropic-sdk-go`. We only use it for Claude Managed Agents with the session tool runner, and everything works. Safe to close the PR?**

Merge it instead. The session tool runner is the Go SDK helper created by `client.Beta.Sessions.Events.NewToolRunner`, and it executes your custom tools when the agent calls them. In an older SDK release, that runner can execute a custom tool call even though the call was denied. A denial is supposed to keep the tool from running, so working code is no evidence that an old release is safe here. Use the runner only with the latest release of the Go SDK, whose module is installed like this:

```bash
go get github.com/anthropics/anthropic-sdk-go/v2
```